**Fetching a specific version of a Managed Agents agent**

By default, retrieving a Managed Agents agent from the Claude API yields its most recent version. A caller who needs one particular version instead adds an int32 number to the query string, and 1 is the lowest value allowed. The parameter that carries this number is `version`, an optional query parameter of the beta Get Agent endpoint.

```
GET /v1/agents/{agent_id}              # most recent version
GET /v1/agents/{agent_id}?version=1    # version 1
```